Hiro, a backend developer, wants his Bash script for the bottom bar of Claude Code to do arithmetic on how full the context window is. He needs a whole number, and his first attempt sometimes printed the word null.

Claude Code passes the figure to status line scripts as `context_window.used_percentage` in the JSON on stdin. One pipeline solves both problems:

```bash
input=$(cat)
PCT=$(echo "$input" | jq -r '.context_window.used_percentage // 0' | cut -d. -f1)
echo "$PCT%"
```

The `// 0` in the `jq` filter substitutes 0 when the value is null, and `cut -d. -f1` keeps only the part before the decimal point. In a local session the percentage is measured against the auto-compact window, or against `context_window_size` when auto-compact is off. Before v2.1.336 it was a percentage of `context_window_size`.